AES's AI-powered auditing system, built with Claude on Google Cloud to automate the energy company's internal safety audits, consists of three layers of AI agents. Document processing agents analyze audit documents and create tasks. Task breakdown agents simplify complex audit tasks. Report generation agents compile results and produce final audit reports. Anthropic's case study on AES lists the layers in that order.